**Q: LTM P/E in the S&P Global plugin's earnings preview: price over four quarters of EPS added together, correct?**

Correct. In the example appendix formulas of the earnings-preview-single skill, from the partner-built S&P Global plugin in Anthropic's financial-services repository, LTM (last twelve months) P/E is share price divided by the sum of Q1 through Q4 EPS:

```html
LTM P/E = <a href='#ref-20'>Price $172.35</a> / (<a href='#ref-8'>Q1 EPS $1.47</a> + <a href='#ref-9'>Q2 EPS $1.84</a> + <a href='#ref-10'>Q3 EPS $1.53</a> + <a href='#ref-11'>Q4 EPS $1.80</a>) = $172.35 / $6.64 = 25.9x
```

Two other examples accompany it. Gross margin is gross profit divided by revenue. Revenue y/y (year-over-year) growth is current-quarter revenue minus year-ago-quarter revenue, divided by year-ago-quarter revenue. The skill illustrates that one with Q3 FY26 revenue of $165.8B against Q3 FY25 revenue of $160.8B, giving +3.1%.